A controller at a design agency is willing to let an assistant find which payment settles which bill, but she does not want anything written to the books until she has seen it.

The `tres-invoice-bill-matching` skill, part of the TRES Finance plugin for Claude Code, tells Claude never to run a mutation (a GraphQL operation that changes data) without explicit approval. Before any mutation, Claude is to show a summary table covering five items: Transaction, Invoice/Bill, Payment Account, Fiat alignment and Sync. It then asks "Apply these changes?" and proceeds only on a clear yes. If the controller hesitates or replies with another question, that is not a clear yes, so under the skill's rule the mutation does not run and the change stays unapplied.